**`CLAUDE_CODE_SESSION_ID`, `CLAUDECODE=1` and stdio MCP servers**

`CLAUDE_CODE_SESSION_ID` and `CLAUDECODE=1` are environment values that Claude Code began passing to stdio MCP server subprocesses in version 2.1.154. That release also changed `claude mcp list` and `claude mcp get`. When their output was piped, these commands had auto-approved and connected to unapproved servers from `.mcp.json`; from 2.1.154 they instead showed such servers with this status:

```
⏸ Pending approval
```